**Can I point the design system marketplace at our main branch?**

*I'd like Claude Desktop on 3P to follow the branch so that I never have to touch the config again. A release tag would also be fine.*

Neither works for design system plugins. In the entry for the Git marketplace, `ref` must be a full 40-character commit, and branches and tags aren't accepted:

```json
"ref": "3f9c1a7be04d52816f0c9d3e8a7b64125de0f983"
```

In the Enterprise Admin Console, the commit goes in the **Ref** field. Updating an organization's design system therefore takes two steps: publish a new version of the plugin, then change the commit in your settings. If the design system doesn't appear and `main.log` shows `unpinned` with the plugin's name, set `ref` to the full commit.